Fatima, a game-studio tools programmer, has taken over a build-notes agent on Amazon Bedrock. She wants two answers about its writing tool: whether it is turned on, and what permission rule applies when it runs.

Those are the two things that the Anthropic Terraform provider reports for that tool. Its `anthropic_beta_bedrock_agent` data source, which represents a Managed Agents agent on Amazon Bedrock, includes the block `tools.agent_toolset_20260401.configs.write`. The block has two read-only attributes. `enabled` is a boolean, and `permission_policy` is the permission policy for tool execution, with the nested attributes `always_allow`, `always_ask` and `auto`.

Fatima retrieves the agent by its identifier. Omitting the optional `version` argument returns the most recent version.

```hcl
data "anthropic_beta_bedrock_agent" "build_notes" {
  agent_id = var.agent_id
}
```